Some Google Workspace organizations block every Marketplace app that has not been allowlisted. In such an organization, a user cannot add the beta Claude for Google Workspace extension to Docs, Sheets, and Slides until the Workspace admin allowlists Claude or installs it as an admin. The restriction comes from Google's settings, not from the user's Claude plan. Its visible sign is the message "This application is not allowed by your administrator".